**We run Claude Opus 5 on Google Cloud. If our account manager approves us for fast mode, can we switch it on there?**

No. Fast mode, which runs the same model with up to 2.5x higher output tokens per second at premium pricing, is listed for Claude Opus 5 on the Claude API only. Neither Google Cloud platform lists that model for fast mode, and neither Microsoft Foundry hosting option does.

You're right about the first step, though. Access to fast mode on Claude Opus 5 begins with contacting your account manager. On the Claude API, the feature is a research preview for this model in both the Messages API and Managed Agents. Messages API requests to Claude Opus 5 also need the `fast-mode-2026-02-01` beta header.